Advice that a Claude Managed Agents session obtains during a turn is delivered either redacted or as plaintext. The source of that advice is the advisor, enabled inside the `multiagent` configuration with `advisor: {type: "enabled", model}`. A developer who builds on this feature meets two related concepts: the distinction between those two delivery forms, and the threads used for the exchanges, which are called consultation threads.